**Google Desktop app client for a managed MCP server**

A Google **Desktop app** client is the type of OAuth client an administrator should always create for a Claude Desktop managed MCP server that signs in with Google. Google doesn't treat this client's secret as confidential, which is why the Enterprise Admin Console accepts it in **Client secret**. A Google **Web application** client is the wrong choice: its secret begins with the same `GOCSPX-` prefix but is confidential.